Kenji runs a small team whose agents read and write shared notes through a hand-rolled set of tools. He has heard that people are discussing a standard way to list, search and update such content, and he wants to find the chat where that conversation happens.

The work belongs to the Model Context Protocol (MCP) Filesystems Working Group. Its mission is to align MCP Resources with general filesystem semantics, so that clients get one interface for discovering, retrieving and modifying filesystem-shaped resources across sources. The group's Discord channel is `#filesystems-wg`.

Besides that channel, the charter lists a biweekly 60-minute working session for technical discussion and proposal review, although that cadence is provisional until the first session sets it.